**We keep a separate staging workspace, but the tunnel our Helm install created showed up in the default one. What controls that?**

The setup component of the Claude Platform MCP tunnel chart (research preview) creates the tunnel in the workspace your federation rule targets. That is the organization's default workspace unless `api.wif.workspaceId` has a value. To have a tunnel created in another workspace, set the key in `values.yaml` before installing:

```yaml
api:
  wif:
    federationRuleId: "fdrl_..."
    organizationId: "00000000-0000-0000-0000-000000000000"
    workspaceId: "wrkspc_..."
```

For a non-default workspace, also add the rule's service account to that workspace, because the Tunnels API authorizes against the service account's workspace memberships. This creation step happens only with programmatic access and an empty `tunnel.id`.